**Q: I've used plenty of REST clients and expect PATCH or PUT for edits. Which HTTP verbs and types does the Anthropic Rust SDK use to create, read and edit organization service accounts?**

Edits go out as POST. On the beta resource `client.beta().organization().service_accounts()`, `update(ServiceAccountUpdateParams)` sends `POST /v1/organizations/service_accounts/{service_account_id}`, and `retrieve(ServiceAccountRetrieveParams)` sends GET to that same path. A new service account comes from `create(ServiceAccountCreateParams)`, which sends `POST /v1/organizations/service_accounts`. Those three methods all return `BetaServiceAccount`.

For the collection, `list(ServiceAccountListParams)` sends `GET /v1/organizations/service_accounts` and returns `Page<BetaServiceAccount>`.

```rust
// params: ServiceAccountUpdateParams -> BetaServiceAccount
client.beta().organization().service_accounts().update(params).await
```